# The plugins root in Claude Code

Claude Code gathers plugin files and its records about them under one directory, the plugins root. The default location is `~/.claude/plugins`, and setting `CLAUDE_CODE_PLUGIN_CACHE_DIR` moves it. Two folders don't follow the move: `synced/`, which holds plugins synced from your claude.ai account, and `.trash/`, which holds plugins that the claude.ai sync removed, for instance after you turn one off on claude.ai or stop syncing. Both remain under `~/.claude/plugins`.

Three folders under the root separate marketplaces, plugin versions and plugin data.

**Marketplaces.** A marketplace added from GitHub, another Git host, or a URL is cloned or downloaded to `marketplaces/<name>/`. One added from a local `file` or `directory` source gets no copy. For that kind, the `installLocation` field in `known_marketplaces.json`, the record of fetched marketplaces, is the path you supplied.

**Versions.** Every installed version of a marketplace plugin has a directory of its own, `cache/<marketplace>/<plugin>/<version>/`. The `<plugin>` segment is the name of the marketplace entry, and `<version>` is the resolved version. `${CLAUDE_PLUGIN_ROOT}` refers to this directory, which means that the path is different for each version.

**Data.** A plugin's persistent directory is `data/<plugin-id>/`, named from the plugin ID and reachable through `${CLAUDE_PLUGIN_DATA}`. Claude Code creates it the first time it is used and keeps it when the plugin updates. It doesn't outlive the plugin by default: uninstalling the only remaining installation deletes it. The `--keep-data` option of plugin uninstall is one of the cases in which it is kept.